Sessions behind Claude Code's self-hosted Agent Proxy can make cloud calls as the proxy's own cloud identity, and the proxy can refuse chosen types of those calls, best-effort only. The types are `secrets`, `credentials`, `compute`, `storage`, and `read-only`; separate several with commas, or write `all`. Be aware that choosing `all` or `storage` can also refuse S3 and Cloud Storage copies that use other credentials. The choice goes in `SELF_HOSTED_AGENT_PROXY_BLOCK_DANGEROUS_CLOUD_CALLS`, which is unset by default.

```bash
export SELF_HOSTED_AGENT_PROXY_BLOCK_DANGEROUS_CLOUD_CALLS=all
```